The spark icon, added to the VS Code activity bar in Claude Code 2.1.70 (March 6, 2026), listed all Claude Code sessions and opened each one as a full editor. That release brought two more VS Code features. Plans gained a full markdown document view in which a user could add comments to give feedback. A native MCP server management dialog also arrived, opened by typing this command in the chat panel:

```
/mcp
```

From the dialog a user could enable or disable MCP servers, reconnect them, and manage OAuth authentication without switching to the terminal.